**Fixing a typo in turn 1 after changing models**

Turns 1 to 5 ran on Claude Opus 5 and turns 6 to 8 on Claude Fable 5.1. You now correct the first user message and send the history to Claude Fable 5.1. The `thinking` blocks from turns 1 to 5 stay valid, as the older model left no conversation record in them to compare. Only blocks from turns 6 to 8 are exposed to failure. What they face is the Claude API's prefix check, the test that everything before a block is unchanged.